The Raw Data Pipe, which delivers uncompressed YUV420 video frames, is the only rendering option in the Linux Zoom Video SDK, according to the Zoom plugin's guide. Linux has no Canvas API, the built-in rendering that the SDK offers on Windows and macOS. Developers therefore render by hand with a framework of their choice among Qt, GTK, SDL2 and OpenGL, and most UIs require YUV-to-RGB conversion.